To accept one specific workload's JWT for Claude API access, write out its full subject, for example `system:serviceaccount:prod:worker`, and the comparison is exact. To accept every subject that starts with the same text, finish the value with `*`, since that trailing character is what enables prefix matching. Either form goes in the `subject_prefix` matcher of a Workload Identity Federation rule.